A front-end developer, Kwame, is building an admin screen that shows a confirmation row right after someone saves a token for an MCP server. The row needs a label, some tags, a date and an "archived" flag. The response to Create a Credential in the Claude API's Managed Agents beta (`POST /v1/vaults/{vault_id}/credentials`) supplies all four.

In the example response for a newly created vault credential, `display_name` ("Example credential") and `metadata` (`{"environment": "production"}`) come back exactly as the request sent them. The first is a human-readable name and the second is arbitrary key-value metadata. `archived_at` is `null`, which means the credential is not archived. `created_at` and `updated_at` hold the same RFC 3339 timestamp, `2026-03-15T10:00:00Z`.

Kwame can map the label to `display_name`, the tags to `metadata`, the date to `created_at`, and set the flag only when `archived_at` is not null.